A bakery franchise's developer assumed even positions in a conversation were staff and odd positions were Claude. Now and then her screening logs credit a baker's words to the assistant, and every label after that point is flipped.

Her service is an AI security server for Inference hooks, which is available only to Claude Enterprise organizations. The transcript leaves out some content, such as Claude's hidden reasoning and raw file bytes. When every block of a turn is excluded, the whole turn is omitted from `messages`. Two entries with the same role can therefore sit side by side, and strict user and assistant alternation can't be assumed. The fix in Python is to read the role from each entry:

```python
user_turns = [m for m in frame["messages"] if m["role"] == "user"]
```

Tool results also appear under `user`, so not every such turn is typed by a person.